Goony is a weekly planner plugin listed in the Claude marketplace. Its listing describes it as planning a person's whole week from inside a chat with Claude. The examples the listing gives of what goes into that week are classes, deadlines, gym sessions, shifts and plans with friends. The planning happens in the conversation itself, where the user talks to Claude and Goony produces the schedule.